To approve a Claude Code plugin's displayed install command by its hash, first run `claude plugin install` with `--json` and take the `sha256` reported in `shownCommand`. Then run the install again and hand that value to `--accept-command`. This route replaces `-y`, and using the two flags together is not allowed. Versions before Claude Code v2.1.271 don't support it.

```bash
claude plugin install <plugin> --accept-command <sha256>
```